Putting people in control, and treating privacy and secure interactions as basic requirements, were the ideas of the framework for safe and trustworthy agents that Anthropic published in 2025. Anthropic says the same thinking lies behind a later agent that works across a user's accounts and acts for them. That agent starts from two layers of protection, namely the Claude model's own safety training and the safeguards found in products like Claude Code and Claude Managed Agents, and it adds new protections suited to acting on someone's behalf. The agent is Claude Duet.